**Claude Code 2.0.72: thinking toggle and file suggestions**

Claude Code 2.0.72 moved the thinking toggle, the shortcut that switches thinking on or off, from the Tab key to Alt+T. The stated reason was to avoid accidental triggers. This release also sped up @ mention file suggestions, the file names offered after typing `@`, making them about 3× faster in git repositories.